Every Thursday, Greg, an engineering manager, checks a spreadsheet and messages teammates who are close to using up their AI allowance, so nobody gets cut off in the middle of a release.

Claude Code can deliver that heads-up itself when the team works through a Claude apps gateway with spend limits, the daily, weekly, or monthly caps that an admin sets. Its usage warnings appear once a developer's utilization passes 75% and again when it passes 95%. The percentage refers to the developer's most-consumed cap, so someone at 80% of a daily cap and 30% of a monthly cap is warned because of the daily one.

Both sides need a recent version: Claude Code v2.1.225 or later on the developer's machine, and v2.1.225 or later on the gateway server. Greg confirms both, then retires the spreadsheet.